Review comments can go straight to the Claude Code coding agent in the terminal through the code review feature in Warp. For work that should happen in parallel across a codebase, there is another mechanism: Claude Code can be launched as a sub-agent. Anthropic's customer case study describes both capabilities as part of Warp's agentic development environment.